`StructuredMessage*` is shorthand for the classes in the Claude API Java SDK whose names begin with `StructuredMessage`. They are non-beta types, defined in `com.anthropic.models.messages` and paired with the `client.messages()` path. `CacheControlEphemeral`, which marks a cached block, has the same status and the same home, so one package import covers both.

```java
// brings in CacheControlEphemeral and the StructuredMessage* classes
import com.anthropic.models.messages.*;
```